# The Stream Object and Basic Video in the Zoom Video SDK for Web

The partner-built Zoom plugin in the anthropics/knowledge-work-plugins repository includes an API reference for the Zoom Video SDK for Web. That reference arranges the SDK in levels. The `ZoomVideo` module sits at Level 0, the singleton `VideoClient` at Level 1, and the `Stream` object at Level 2. Stream is where media operations live: video, audio, virtual background, screen share and processors. An application obtains it by calling `getMediaStream()` on the `VideoClient`, and that call must come after the session has been joined.

Once Stream is available, `startVideo(options?)` turns the camera on and `stopVideo()` turns it off. Each returns `ExecutedResult`. Three further methods deal with camera hardware. `getCameraList()` returns the cameras as `MediaDevice[]`, `getActiveCamera()` returns the ID of the current camera as a string, and `switchCamera(cameraId)` changes to another one.

Showing video on the page is a separate step. `attachVideo(userId, quality, element?)` attaches a user's video to the DOM and returns `Promise<VideoPlayer>`. Its counterpart, `detachVideo(userId, element?)`, returns `Promise<VideoPlayer | VideoPlayer[]>`, so the result may be one player or an array of them.

Quality levels come from the `VideoQuality` enum:

```typescript
enum VideoQuality {
  Video_90P = 0,
  Video_180P = 1,
  Video_360P = 2,
  Video_720P = 3,
  Video_1080P = 4
}
```

The pieces fit together like this:

```typescript
// client is a VideoClient that has already joined the session
const stream = client.getMediaStream();
stream.startVideo();
const me = client.getCurrentUserInfo();
const player = await stream.attachVideo(me.userId, VideoQuality.Video_360P);
```